`workspace_id` tells which workspace usage or costs are attributed to in reports from the legacy Usage and Cost API for Claude Console organizations. For the default workspace, its value is `null`. This holds for usage from `/v1/organizations/usage_report/messages` and for costs from `/v1/organizations/cost_report`, so code that reads either report needs to accept a `null` in that field.